Seeing which kinds of spending drive a business's costs, and catching trends before they turn into problems, calls for expenses sorted by category. A FreshBooks user can request that category breakdown from Claude in plain language. The Claude marketplace listing presents this ability under the heading "Understand Where Your Money Goes", as one of the uses of the FreshBooks connector.